An outsourced controller faces a dozen unpriced transactions across several tokens and dates and wants them all valued in one go. TRES Finance's `getBatchStatelessPricingByAssetClass` query prices multiple assets at once, with each request giving `assetClass` (the asset class ID as a string), `currencies` and `timestamp`.

```graphql
query GetBatchPricing($requests: [GetBatchPricesByAssetClassRequest]!) {
  getBatchStatelessPricingByAssetClass(requests: $requests) {
    prices
    assetClassId
    symbol
  }
}
```

```json
{
  "requests": [
    { "assetClass": "4272", "currencies": ["USD"], "timestamp": "2018-06-18T19:13:45Z" },
    { "assetClass": "9082", "currencies": ["USD"], "timestamp": "2020-11-27T20:06:54Z" }
  ]
}
```

The tres-cost-basis skill in the TRES Finance plugin for Claude Code tells Claude to take each `missing_fiat` financial issue (a sub-transaction with no fiat price), collect its `assetClass.id` and `tx.timestamp`, and send one request per issue. Claude then shows the prices it found and asks whether to apply them. The bulk fiat edit runs only if the controller confirms.